**Agent roles in the translation step of the Claude Code Migration Kit**

The translation step of Anthropic's Claude Code Migration Kit divides work on each file among specialised agents, and all of them read the rulebook. The kickoff prompt, `prompts/04-translation-kickoff.md`, defines three kinds of role.

An *implementer* translates exactly one file. Wherever the rulebook leaves a question undecided, the implementer leaves a greppable marker such as `TODO(port)`, and it ends the file with a status trailer.

Two *reviewers* then examine the result adversarially, each in a separate context. They begin from the assumption that the translation is wrong, they change nothing, and each finding must cite a rule or a source line. When the two disagree, a third reviewer rules, and its default is not-confirmed.

*Fix agents* apply confirmed findings and nothing else. A finding that they cannot fix gets flagged.

Models are assigned by role and set explicitly on every agent call. Implementers run on the implementer model and reviewers on the reviewer model, while fixers use the implementer model unless the Model plan says otherwise. Letting an agent inherit the session's default model counts as a deviation and has to be logged.

The kit defends the cost of this arrangement by calling four agents per file "the multiplier and the product". By its account, Run 1's catches came from adversarial review at the map, inventory and bakeoff stages. It adds that the one run to skip the per-file pass met, in the compile step, the exact class of failure that the pass exists to catch.